**MCP Server Dev: which command for adding widgets, and which for bundling?**

Each job has its own command in the MCP Server Dev plugin for Claude. To add interactive widgets to your MCP (Model Context Protocol) server, such as a contact picker or a confirmation dialog, use:

```
/mcp-server-dev:build-mcp-app
```

To turn a local server into a distributable MCPB bundle, which is an installable package of the server and its runtime, use:

```
/mcp-server-dev:build-mcpb
```

Both are separate from the plugin's entry skill, `build-mcp-server`, which runs the guided workflow.